**Code Review: `read_resource` in a Python MCP Client**

The submitted method reads a Model Context Protocol (MCP) resource, meaning server data that the application will place in a prompt for Claude.

```python
async def read_resource(self, uri: str) -> Any:
    result = await self.session().read_resource(uri)
    resource = result.contents[0]
    return json.loads(resource.text)
```

**Comment 1: wrap the URI.** The method accepts `uri` as a `str`, which is fine for callers. Before the value goes to the session's `read_resource`, wrap it as `AnyUrl(uri)`. Taking `result.contents[0]`, the first item of the contents, is correct and can stay.

**Comment 2: add the imports.** The file needs `from pydantic import AnyUrl` for the wrapper and `import json` for the parsing.

**Comment 3: do not assume JSON.** MCP resources can return different types of content, and this version parses all of them as JSON. Check `resource.mimeType`, the MIME type that labels the content's format. JSON resources need parsing, while plain text resources can be returned as-is. Guard that check with `isinstance(resource, types.TextResourceContents)`.

Suggested revision:

```python
import json
from pydantic import AnyUrl

async def read_resource(self, uri: str) -> Any:
    result = await self.session().read_resource(AnyUrl(uri))
    resource = result.contents[0]

    if isinstance(resource, types.TextResourceContents):
        if resource.mimeType == "application/json":
            return json.loads(resource.text)

        return resource.text
```

The revised method calls `json.loads` only when the MIME type is `application/json`, and it returns `resource.text` unchanged for other text resources.